A startup sells a coding assistant and calls Claude through the Claude API. A large customer wants a Claude Fable model in the product, and would like the startup's team, not Anthropic's, to review what safety monitoring finds. The engineer needs to know which Fable versions can be put in that customer's model picker.

Enterprise Frontier Safeguards (EFS) for customer traffic addresses this request: eligible customers use supported models while their safety data stays in a bucket that the startup or the customer holds. On the Claude API, three Fable models are supported: Claude Fable 5.2, Claude Fable 5.1 and Claude Fable 5. Claude Models on Google Cloud (Anthropic managed) supports the same three.

The engineer can offer any of them, sending requests through the Messages API, where EFS is in beta. Anthropic must first approve the startup to offer EFS.